**When to repeat a step and when to stop: MCP tunnels in Claude Enterprise**

An MCP tunnel carries Claude's connector requests to your MCP server through a stack that you run. Some maintenance steps on that stack are meant to be repeated, and one has a stopping point. For a research preview tunnel, this guidance applies only on release 3.0.0 or later.

*A second Argo CD sync.* After a sync fails at setup, you correct the error, delete the objects it left behind and sync again. That new sync can fail immediately with the message from the first one. In that case, start one more sync.

*A second certificate renewal.* When the setup component issues the server certificate, its renewal can log `setup did not finish the change to a new CA` or `run init first`. Setup has to run before you retry. If the setup component created the certificate authority (CA), run setup with a new token. If you created the CA, run setup again without one. The repeated renewal skips when setup has already issued a new certificate. A certificate with more than 30 days left produces `not yet due for renewal; skipping`, and a renewal that succeeds produces `certificate renewal completed successfully`.

*A second verification, and no more.* Release charts and images are verified with cosign. On `no signatures found`, confirm three things and verify again: cosign is version 3 or later, the address is the public one on `us-docker.pkg.dev`, and the digest matches the published MCP tunnel releases. Should the same error return, or should cosign print anything other than that error or `tuf refresh failed`, contact your Anthropic account team and leave the chart or image unused.